**Q: Why do I only get 20 projects back from the Compliance API? Can I ask for 500 at once?**

Twenty is the default for the `limit` query parameter of `GET /v1/compliance/apps/projects`, the List projects endpoint. That optional parameter sets the maximum number of results in a response. It has a minimum of 1 and a maximum of 100, so 500 is out of range. Set it to 100 for the largest pages:

```bash
curl "https://api.anthropic.com/v1/compliance/apps/projects?limit=100" \
    -H 'anthropic-version: 2026-10-21' \
    -H "Authorization: Bearer $ANTHROPIC_COMPLIANCE_API_KEY"
```

To collect more than 100 projects, follow the pagination by passing each response's `next_page` token as the `page` parameter. The limit is a ceiling, and a page can hold fewer projects than you asked for, even none, while `has_more` is true.